**Sessions and `conversation_id` in a port to the Claude Agent SDK**

Sessions and `conversation_id` are the OpenAI Agents SDK's two mechanisms for conversation state, and each has its own match in the Claude Agent SDK for Python. Sessions, which are client-managed, map to reusing the same `ClaudeSDKClient`, the context manager that runs the agent. The server-managed `conversation_id` maps to `resume=session_id`, which is disk-backed.